**Q: Under Jamf's AI rules, my understanding is that using Claude Enterprise needs no sign-off but a custom Skill does get reviewed. Do I have that right?**

A: You do. Anthropic's case study describes three paths in Jamf's "One Framework, Three Roads" governance model. The Express lane covers approved tools like Claude Enterprise, with no special approval required. The Toll Road handles configured use cases, such as custom Skills and MCP connectors, which need documentation and department-level review. The Off-Road path covers fully custom API implementations, which require architecture and security sign-off. An HR partner drafting job descriptions picks up the tool and goes, while a software engineer embedding Claude into a workflow knows architecture sign-off is needed.